**Two questions to answer first when role checks fail**

Do the IAM roles have fixed names like `anthropic-efs-ingest`? Has this bucket ever passed **Test setup** in the Claude Console? The answers decide how to proceed when several checks fail on a customer-owned bucket for Enterprise Frontier Safeguards (EFS, in beta), and a correctly created bucket and roles can hit this too. Most of the messages say a role "must have the setup template's trust policy". The first one begins "Anthropic could not assume the verify role".